Editing the manifest's `name` from `sales-toolkit` to something else and then uploading the files to the existing `sales-toolkit` plugin produces a `400` from the Claude Enterprise Plugins API, and the fix is to correct the manifest `name`. Uploads that violate the requirements shared with plugin creation also get `400`, while request bodies over 200 MB get `413`. These checks apply to the create-version body, which carries the same `files[]` and `release_notes` fields as a create-plugin request.